**The `text` field of the `/fire` request body**

`text` is an optional field in the request body of the `/fire` endpoint, which starts a Claude Code cloud scheduled task (formerly a routine, in research preview) through its API trigger. It carries run-specific context, such as an alert body or a failing log, and the task receives it alongside its saved prompt.

```json
{"text": "Sentry alert SEN-4521 fired in prod. Stack trace attached."}
```

The value is freeform and is not parsed. JSON or another structured payload placed in `text` reaches the task as a literal string.